# Specification: Lint Rules for `model` Objects in Managed Agents Definitions

This specification describes a pre-merge linter for agent definitions on Claude Managed Agents (beta). It inspects the `model` config object, which holds the model name in `id` plus optional `speed`, `effort` and `inference_geo`. The linter is given the target platform as input.

**Rule 1: removed fast mode.** Reject `speed: "fast"` when the model is Opus 4.7 or Opus 4.8. Both lost fast mode, and the API answers such a request with an error.

**Rule 2: fast mode by platform.** Accept `speed: "fast"` for Claude Opus 5.5 when the target is the Claude API or Claude Models on Google Cloud (Anthropic managed). Accept it for Claude Opus 5 only when the target is the Claude API. This rule is specific to Managed Agents and must not be reused to check Messages API requests.

**Rule 3: effort values.** The level must be one of `low`, `medium`, `high`, `xhigh` or `max`. Two spellings pass: the bare string, or an object whose `type` is the level.

**Rule 4: geography values.** `inference_geo` pins the geography that serves the agent's model requests and allows exactly `"us"` or `"global"`. Apply this rule to per-session `model` overrides too, since the field takes effect there.

**Passing samples**

```json
{"id": "claude-opus-5-5", "speed": "fast"}
{"id": "claude-opus-5-6", "effort": {"type": "xhigh"}}
{"id": "claude-opus-5-6", "inference_geo": "global"}
```

**Failing samples**

```json
{"id": "claude-opus-5-6", "effort": "extreme"}
{"id": "claude-opus-5-6", "inference_geo": "eu"}
```

The first fails Rule 3 and the second fails Rule 4.